On Monday mornings an application security engineer checks what has turned up across her team's work, including issues and pull requests. She asks a colleague whether Claude can be given tools for that.

Her colleague points her to Pi Security, a plugin in the Claude marketplace whose listing calls it an agentic product security platform. It has two tools for findings and four under the name gatekeeper:

```
pi_finding_get
pi_findings_list
pi_gatekeeper_issue_get
pi_gatekeeper_issues_list
pi_gatekeeper_pr_get
pi_gatekeeper_prs_list
```

The six names form three pairs, covering findings, gatekeeper issues and gatekeeper pull requests, which the names shorten to `pr`. In each pair a singular noun goes with `_get` and a plural noun goes with `_list`, as in `pi_gatekeeper_pr_get` and `pi_gatekeeper_prs_list`.